**Our migration to Claude Platform on AWS will stretch over a quarter. Will we get one combined bill while both organizations are live?**

No, expect two separate billing streams. The organization you're leaving keeps its current billing, unchanged, while usage in the new Claude Platform on AWS organization is billed through AWS Marketplace. A quarter-long overlap works on the technical side as well. The new organization is independent of the old one, and the two can serve traffic in parallel, so no hard cutover is needed. You can move one workload, watch it run, and then move the next, continuing until all traffic goes to the new organization. Each workload's charges follow the organization that serves it.